# Test plan: checking an `approve` function for Managed Agents in Rust

With Claude Managed Agents (beta) and the `auto` permission policy, a tool call can pause until the application allows or denies it. In the Anthropic Rust SDK's pattern for streaming session events over SSE, the developer supplies that decision through a function named `approve`. It either asks a person or applies the developer's own rule.

**Setup.** `approve` receives the tool's name and the tool's input as a `serde_json::Value`. The other developer-written function, `run_custom_tool`, takes the same pair, so one set of fixtures serves both. Run `cargo add serde_json` to bring in the crate.

The code under test uses three helpers that belong to the application:

```rust
fn approve(name: &str, input: &serde_json::Value) -> bool {
    if !someone_is_watching() {
        return false;
    }
    passes_our_rule(name, input) || ask_operator(name, input)
}
```

**Cases.**

| Case | Condition | Expected result |
|---|---|---|
| A | Nobody is watching the run, any tool | `false` |
| B | Watched, and the rule accepts the name and input | `true` |
| C | Watched, the rule does not accept, the operator says yes | `true` |
| D | Watched, the rule does not accept, the operator says no | `false` |

**What the cases protect.** Case A enforces the requirement for unattended runs, which is that paused calls are denied. Cases A and D together fail any implementation that returns `true` unconditionally, and allowing every paused call is never acceptable. Cases B and C exercise the two permitted sources of a decision, the developer's rule and a human answer.